A chief revenue officer is skeptical when a colleague says that automating paperwork could help the team close more deals. Saving time makes sense to her, but she can't see how it changes who wins.

Anthropic's case study on Attention, the sales automation platform that runs on Claude, lays out the link. Attention customers reported up to 40% improvements in win rates. The case study attributes this to Claude-generated outputs, namely coaching scores, CRM (customer-record) data and follow-up emails, that sales teams trust enough to act on in live deals. When a coaching score is reliable, managers use it, reps improve and win rates go up. When a follow-up email is well-calibrated, reps send it and deals progress. The 40% is an upper figure that customers reported, and the case study says such results depend on teams trusting the reasoning layer.